A software developer who volunteers on education projects has watched communities where rules existed on paper but the people in charge ignored them. Before investing time in Anthropic's GitHub repository anthropics/k12-teacher-skills, he asks what actually happens to someone who breaks the rules there, and whether those running the project are exempt.

The Code of Conduct for anthropics/k12-teacher-skills sets out three possible consequences. Participants who violate it may be warned, temporarily banned, or permanently removed from project participation. The project maintainers determine which of these applies. Maintainers are not outside the rules: those who do not follow the Code of Conduct, or who do not enforce it, may face the same consequences. A maintainer could therefore be warned, temporarily banned or permanently removed for failing to enforce the code as well as for violating it.